Tap-mode voice dictation in Claude Code got longer limits in version 2.1.332. The microphone stays on until 60 seconds pass without new words or until 10 minutes have elapsed; the earlier limits were 15 seconds and 2 minutes. When dictation reaches either limit, the text is kept unsent, and the next tap adds to it.